Rosa maintains a thin in-house HTTP client for her company's agents. She is adding a method that fetches details of the container where an agent keeps its notes, and she must decide which extra headers the method should let callers set.

For the Claude API's beta Retrieve a Memory Store endpoint (`GET /v1/memory_stores/{memory_store_id}`), three headers are listed, and each is marked optional:

- `anthropic-version`, a string
- `anthropic-beta`, an array of AnthropicBeta values
- `anthropic-workspace-id`, a string

A memory store is a named container for agent memories, scoped to a workspace. Rosa types the version and workspace arguments as strings and the beta argument as a list. Although optional, `anthropic-version` and `anthropic-beta` appear in all of Anthropic's example requests for this endpoint, and the Claude Platform on AWS example also sends `anthropic-workspace-id`.